**Rank is shown, but tool calls, errors and latency are empty**

A published Claude directory server can display a directory rank and a Used a tool count while having no latency, error rate or tool call total in the developer portal's beta metrics. This happens when all users connect over the legacy WebSocket transport. Rank and Used a tool come from the MCP message stream, which includes WebSocket as well as HTTP, whereas the three missing figures are measured at Anthropic's HTTP connector proxy.